Every Friday, Priya, a customer success manager at a logistics software company, opens four browser tabs for each customer: product usage, the support queue, survey scores and the goals document from onboarding. An hour later she still can't say plainly whether the account is in trouble.

Account tracking, a Sales use case for Claude Cowork, fits this job. Cowork weighs the account's usage data, support tickets, NPS (Net Promoter Score) responses and success plan together. It then writes an account health summary that rates the account green, yellow or red and names two actions to take this week. Priya puts her files in one folder, points Cowork at it, and asks for the color, the reason and the two actions. The summary is written back to that same folder.